A board member at a community loan fund asks whether any peer lender has built AI tools for both its research and its lending, and how far along those tools are.

Pacific Community Ventures (PCV), a nonprofit community lender, has two Claude-powered solutions, both built by its own team. The first is AIKKA, a voice survey tool that serves PCV's research centered on the workers and owners behind the numbers. The second is an underwriting co-pilot, a tool meant to assist the underwriters who decide on loan applications.

The two were at different stages when the Claude case study on PCV was written. AIKKA was already in use and had reached close to 300 workers in a single nationwide survey. The underwriting co-pilot was still in early development, so the board member should read it as work in progress.